**Guide: matching a question to a Tabs MCP connector tool**

According to Tabs, people use its MCP (Model Context Protocol) connector by connecting their AI tools to Tabs and asking questions in natural language, without writing any custom integration code. Knowing the connector's 24 tool names shows which subjects a question can cover. The groupings below are read from those names.

*When the question is about who you do business with,* the relevant tools are `customers_list`, `customers_get` and `customers_contacts_list`, with `list_merchants` and `merchants_info_get` for merchants.

*When it concerns what is sold,* look to `products_list` and `products_get`, or to `items_list` and `items_get`.

*For questions about an agreement,* the Tabs connector has `contracts_list` and `contracts_get`. Narrower contract questions line up with `contracts_billing_term_groups_get`, `contracts_performance_obligations_get` and `contracts_usage_get`. Commitments are covered by `commitments_list` and `commitments_get`, and renewals by `renewals_list`.

*If the subject is money billed, received or credited,* invoices map to `invoices_list` and `invoices_get`, and payments to `payments_list` and `payments_get`. Credit memos have three tools: `credit_memos_list`, `credit_memos_get` and `credit_memos_by_invoice`.

A single question can touch several groups. A user asking Claude about one customer's contracts and invoices is asking about subjects that match the customer, contract and invoice tools together. The user phrases that request in ordinary words, since Tabs says the connector takes natural-language questions and needs no integration code.